Public exposure and unencrypted transport are both shut off on a customer-held Enterprise Frontier Safeguards (EFS) bucket in Amazon S3. Public ACLs and policies are stopped by `block_public_acls`, `block_public_policy`, `ignore_public_acls` and `restrict_public_buckets`, each `true` in the Terraform setup. Ownership is `BucketOwnerEnforced`, versioning is `Enabled`, and default encryption uses `sse_algorithm = "aws:kms"` with the setup's own KMS key and `bucket_key_enabled = true`. Any request made without TLS, meaning `aws:SecureTransport` is `false`, is denied every `s3:*` action by the policy statement `RequireTls`.